**Q: I'm new to this. Sometimes my response has `container: null` and sometimes it's an object. What decides that, and what's inside?**

The `container` field of a `Message` response in the Claude Messages API describes the container used in that request. It is non-null if a container tool, such as code execution, was used, which explains why it is filled in on some responses and null on others.

When the object is present, it has three fields:

- `id`: a string identifying the container used in the request.
- `expires_at`: a string in date-time format giving the time at which the container will expire.
- `skills`: an array of the skills loaded in the container, or null.

Check for null on both `container` and `container.skills` before reading further into them.